**I need to sign off that Claude is off in #vendor-sync. Two of our Enterprise Grid workspaces share it. Does this Python read settle it?**

```python
import anthropic

client = anthropic.Anthropic()

channel = client.beta.organization.claude_tag.slack_channels.retrieve(
    "slch_011CZkZmRt4vNq8sHbYw2KdX",
    include_inherited=True,
)

print(channel.settings.enabled)
```

It doesn't settle it, even when it prints `False`. In a channel shared across Grid workspaces, Claude can be on because it's turned on for the same channel under another workspace. The Claude Tag API, a beta for Claude Enterprise organizations only, can show Claude as off in your read while that other setting has it on.

Before signing off, check whether Claude is turned on for the channel under the second workspace. Review your Slack defaults as well, the organization-wide values set in claude.ai, since Claude might use only those in a shared channel.